**My guess is that the "Claude Code: Foundations" webinar is just an installation walkthrough and stops once the tool is running. Am I right?**

No, installation is only where it begins. In its one hour, Anthropic's "Claude Code: Foundations" webinar covers three stages. It starts from a cold install and carries on until a bug is fixed. It then teaches Claude the rules of your codebase. Last, it shows how teams scale from a single agent to a fleet of agents. Someone who has already installed Claude Code still has the bug fix, the codebase setup and the scaling material ahead of them.